# Checklist before starting a sandboxed Claude Code session

Bash sandboxing limits where Claude's shell commands can write and which hosts they can reach. It can fail when Claude Code starts, or stop working later in a session, and it can affect certain new files after a command ends. These checks cover both the machine and the project folder.

**1. Are the packages installed?** On Linux and WSL2, install `bubblewrap` and `socat`. Do this before trying any other fix for startup or mid-session sandbox errors.

**2. On Ubuntu, is the AppArmor restriction on user namespaces active?**

```bash
sysctl kernel.apparmor_restrict_unprivileged_userns
```

A result of `1` means that it is on. These messages point to it:

- `Ubuntu's AppArmor restriction on user namespaces stops bubblewrap here`
- `setting up uid map: Permission denied`
- `loopback: Failed RTM_NEWADDR: Operation not permitted`

For as long as the restriction stops bubblewrap, Claude's shell commands run unsandboxed, unless the `sandbox.failIfUnavailable` setting is on.

**3. Will the work create anything named `HEAD`, `objects`, or `refs`?** Those names can make a folder resemble a bare git repository. Once a sandboxed command ends, Claude Code can rename or delete a new entry with such a name, even if you made it yourself. It can delete a new `.git` file or an empty `.git` folder as well.

**4. Do you need to keep a new `objects` or `refs` folder?** Make sure that no `HEAD` file or symlink is beside it when you start Claude Code sessions, and leave something inside it so that it isn't empty.